Claude Code had split Zofia's security-library audit across several subagents, the helper agents that a session runs for parts of a task. She wanted to step out to her list of other jobs, but she remembered an earlier attempt in which the helpers were restarted shortly afterward. Since then she had sat and watched until they finished.

The key she avoided was `←`, which backgrounds the current session so that it keeps running without a terminal attached, and opens agent view (in research preview). In older versions, pressing it while subagents were running restarted them after ten seconds. Claude Code v2.1.203 changed the behavior: pressing `←` while subagents were running began waiting for them instead. On that version, Zofia could press `←` in the middle of the audit without triggering the ten-second restart. Agent view's keyboard shortcuts may change as the feature evolves.